Looking through Claude Code's plugin folder, Bashir finds copies of two plugin catalogs he added but no trace of a third, which he is building in a folder on his own machine. He wonders whether adding it failed.

These catalogs are plugin marketplaces. Claude Code keeps the clone or download of a marketplace added from GitHub, another Git host, or a URL in `marketplaces/<name>/` under the plugins root, which is `~/.claude/plugins` unless `CLAUDE_CODE_PLUGIN_CACHE_DIR` is set. A marketplace added from a local `file` or `directory` source has no copy there.

To verify his third marketplace, Bashir opens `known_marketplaces.json` in the plugins root, the file that records each marketplace Claude Code has fetched. For a local source, the entry's `installLocation` is the path he gave when adding it.